**My report-building tool is slow, so I answer Claude right away with `status: "running"`. My loop quits at `end_turn` and the finished report never gets delivered. Isn't `end_turn` always the end?**

With async tools it isn't. An async tool on the Claude API is a slow tool call that you answer immediately with `status: "running"` and complete later. While such a call is still running, the loop must not stop at `end_turn`, because it still has to send the call's result. Track which calls are outstanding and exit only when none remain.

This logic has to live in a manual loop that you write over the Messages API. The SDK tool runner (beta), otherwise the default for custom-tool agents, does not support async tools.